**Troubleshooting the Claude API memory tool (`memory_20250818`)**

These entries assume a Python backend modeled on the Claude Cookbook's sample handler, which executes Claude's memory calls against a local directory.

**A session opens with a `view` of `/memories` that no prompt of mine requested.** This is the intended protocol. With the `memory_20250818` tool, the Claude API auto-injects a system prompt that tells Claude to view its memory directory before doing anything else. The backend has to answer that call even when nothing has been saved.

**I am unsure what `view` should return.** The sample handler uses `/memories` as the default path and branches on what it finds there:

```python
if p.is_dir():
    entries = sorted(p.iterdir())
    if not entries:
        return "(empty directory)"
    return "\n".join((f"{e.name}/" if e.is_dir() else e.name) for e in entries)
content = p.read_text()
lines = content.split("\n")
return "\n".join(f"{i + 1:4d}\t{line}" for i, line in enumerate(lines))
```

Here `p` is the resolved path. A directory yields its entry names or a note that it is empty, and a file yields its contents with a line number before each line.

**A call returns `Error: unknown command`.** The handler picks its branch from the `command` field of the tool input, and this value matched no branch. A complete handler has six: `view`, `create`, `str_replace`, `insert`, `delete` and `rename`. Check that none is missing and that each returns a string.

**`str_replace` returns an error asking to be more specific.** The sample refuses the edit when `old_str` occurs more than once, and a longer string that matches a single place resolves it. It returns a different error string when `old_str` is not in the file at all.